Claude Managed Agents (beta) is not eligible for zero data retention, abbreviated ZDR. One exception exists: self-hosted Managed Agents under Legacy ZDR. Outside that combination the ineligibility applies. Sessions in Managed Agents are stateful resources, and the transcript of a session continues to exist until you delete it.